Amara answers support tickets for a helpdesk product, and she keeps pasting the same instructions to customer administrators who can't work out where to enter the URL that lets Claude sign their people in.

Those customers are setting up Enterprise Managed Auth, the feature on Claude Team and Enterprise plans that connects an organization's users to a connector automatically, which Claude calls auto-connect. Developers who support it should publish a setup guide that walks administrators through the product's admin settings: the on/off control, the trusted issuer URL field, and the tenant ID if the product uses one. The guide should include how to enter a Claude issuer URL, which has the host `identity.anthropic.com`.

Once Amara's team adds the guide's URL to their connector directory listing, Claude shows the link during auto-connect setup.